No reinstall is needed when a desktop extension that came from the in-app registry was switched off in Claude Desktop for not being permitted and a Team or Enterprise plan Owner later permits it. The extension resumes at the app's next check of the organization's list. That automatic recovery does not extend to extensions installed from a file. The list being checked is the desktop extension allowlist, and adding the extension to it triggers the return.